**Q: Is `temperature: 0` still the way to get steadier answers from Claude Opus 4.8 on the Claude API?**

No. Claude Opus 4.8 has no sampling parameters, so a request carrying `temperature`, `top_p` or `top_k` fails with HTTP 400 `invalid_request_error`. The value you pick isn't the problem. The field itself is rejected, and the fix is to delete it from the request body.

The removal covers Claude Opus 5.6, Claude Sonnet 5.6, Claude Opus 5.5, Claude Opus 5, Fable 5/5.1/5.2, Opus 4.8 and Opus 4.7. One narrow exception exists among them: Claude Sonnet 5.6 can accept a default value on API versions before `2026-10-21`. A 400 isn't retryable, so resending the same body won't help.